**Question:** Are "Anthropic Console" and "Claude Console" two separate products? My notes mention both, plus a pile of URLs.

**Answer:** They are one product, renamed on September 16, 2025, when Anthropic unified its developer offerings under the Claude brand:

| Old name | New name |
|---|---|
| Anthropic Console (console.anthropic.com) | Claude Console (platform.claude.com) |
| Anthropic Docs (docs.anthropic.com) | Claude Docs (docs.claude.com) |
| Anthropic Help Center (support.anthropic.com) | Claude Help Center (support.claude.com) |

The Claude Console was to be available at both URLs until January 12, 2026, after which console.anthropic.com would automatically redirect to platform.claude.com. That redirect was announced as live on January 12, 2026. The docs moved again on November 19, 2025, to platform.claude.com/docs.